Claude Duet, Anthropic's proactive agent app, was designed around the Claude Opus 5.5 model. Anthropic says that what makes the app so helpful is its judgment. The company built Claude Duet to be resourceful and to make three kinds of decisions: what needs the user, what can wait, and when to check with the user first.